While testing a real-estate listing writer with cURL, a developer needs to tell Google's endpoint which version of the API her request follows. Her draft command puts that value among the HTTP headers, and she is not sure which value to use.

On Claude Models on Google Cloud (Google managed), a header is the wrong place for it. A cURL request carries `anthropic_version` as a field inside the JSON body. She can set it to `vertex-2023-10-16` or to API version `2026-10-21`. This body uses the second option:

```json
{
  "anthropic_version": "2026-10-21",
  "max_tokens": 1024,
  "messages": [
    {"role": "user", "content": "Describe a two-bedroom flat with a balcony."}
  ]
}
```

The body has no `model` field because the endpoint URL names the model. Developers who use the Anthropic SDK skip this step, as the SDK sets `anthropic_version` for them.